**Who does what in the PR review play**

Anthropic's AI-native SDLC playbook places pull request review in Stage 5 (Deploy). Its rules for that stage are that review goes both ways, that governance is enforced as the agent acts, and that the agent does everything up to the production gate and nothing beyond it. The work divides by role.

**Admin.** With the managed Code Review service, which the playbook calls the fastest start, an admin turns it on and picks repositories. A team that needs pipeline control, or wants API calls to go through its own cloud agreement (AWS Bedrock, Google Vertex or Microsoft Foundry), runs the claude-code-action in its own CI.

**Tech lead.** This person writes REVIEW.md at the repo root. The policy has passes for bugs and logical errors, for security and vulnerabilities, and for compliance against spec.md, plan.md and design principles. It states what is Important, what is a Nit, and what to skip.

**Claude.** It checks incoming PRs against the organization's policies, giving all of them the same passes and ranking findings by severity. It also handles comments on its own PRs.

**Reviewer or author.** Under the claude-code-action, either can tag @claude on a review comment to have it addressed and the fix pushed, with request and change both preserved in the thread. In the managed service, the comment `@claude review` requests a new review instead.

**The team.** For PRs that Claude opened, teams build a custom slash command that works through unresolved comments and failing checks and pushes fixes until the PR is green.

**Code owner.** Such a PR then waits only on this person's approval. Human review centers on intent and risk.